**Troubleshooting Message Batches in Ruby (Claude API)**

These entries cover common problems with Message Batches, the Claude API feature for submitting many message requests together, when used from the Ruby SDK.

**The polling loop never exits.** Look at the comparison first. Batch statuses and types in the Ruby SDK are Symbols, so a check against the string `"ended"` never matches. This loop keeps sleeping even after the batch is finished:

```ruby
# Wrong: String comparison
sleep 60 until client.messages.batches.retrieve(batch.id).processing_status == "ended"
```

The fix is one token:

```ruby
sleep 60 until client.messages.batches.retrieve(batch.id).processing_status == :ended
```

If the loop already compares with `:ended`, the batch may still be running. A batch can need as long as 24 hours, so keep `batch.id` somewhere durable and resume polling from it if the process restarts.

**Calling `client.messages.batches.results` fails.** That method doesn't exist in Ruby. Replace it with `client.messages.batches.results_streaming(batch.id)` and iterate with `.each`.

**A failed request needs a diagnosis.** When an entry's `result.type` is `:errored`, the error type sits two levels down, at `result.error.error.type`. The repeated `error.error` is intentional:

```ruby
client.messages.batches.results_streaming(batch.id).each do |entry|
  result = entry.result
  next unless result.type == :errored
  puts "[#{entry.custom_id}] #{result.error.error.type}"
end
```

The Symbol rule applies here as well: `result.type == "errored"` would be false for every entry, and the loop would print nothing.